**Users see a freeze whenever my compaction loop runs. Is that unavoidable?**

*I implemented the basic on-demand loop on the Claude API, and the chat hangs until the summary is back.*

The basic loop behaves that way by design: it summarizes the whole conversation while your application waits. Compaction on demand (beta, header `compact-2026-09-04`) has a background option for conversations that can't pause. The summary request runs while work continues, and you swap the returned block into `messages` when it arrives. You can combine this with keeping recent turns, so the summary covers only older ones.

If you send thinking blocks back on a model with preserved thinking, background compaction brings in conditions for keeping that thinking valid. Switching to compaction at a token threshold won't help, since it can't run in the background.